**I'm writing up where our Claude data lives. If it's stored in the US, can I say it's processed only in the US as well?**

Not by default, because storage and processing are separate. Data from Claude Team and Enterprise plans is stored in the United States, but processing may by default route through data centers in the US, Europe, Asia and Australia. The option to narrow this belongs to one group of customers: Enterprise plans on usage-based billing can restrict inference, the processing in which the model produces its responses, to the US. Unless your organization is on such a plan and has applied that restriction, write that storage is in the United States and that processing may route through those four regions.